**Archiving in Claude Managed Agents**

Archiving is the operation that marks a Claude Managed Agents resource as finished. It applies to all three resource types: an agent (a reusable config of model, system prompt and tools), an environment (a container template), and a session (one self-contained run that binds an agent to an environment). An archive call has three effects. Any live container is torn down, the resource stops counting against your workspace quotas, and the resource is hidden from default list views. In the Python SDK, the archive methods sit under the `client.beta` namespace, one for each resource type.